**Q: Our desktop automation agent declares the `computer_20250124` tool. I assumed tool versions carry over between Haiku models, so only the model name needs changing for Claude Haiku 5.5?**

This one doesn't carry over. The `computer_20250124` tool returns an error on Claude Haiku 5.5, which makes it a breaking change from Claude Haiku 4.5. Changing only the model name leaves you with failing requests.

Replace it with `computer_toolset_20260801`. One platform has a second option: on Amazon Bedrock, `computer_20251124` also works with Claude Haiku 5.5. That alternative is tied to Amazon Bedrock, so if your agent runs elsewhere, `computer_toolset_20260801` is the replacement to use.